**I'm guessing the user-management example in Anthropic's agentic coding guide just says "make a users table" and lets Claude Code pick the columns. Right?**

No. The sample user-management API prompt in the appendix of "Scaling agentic coding across your organization" lists every User field with its type and constraints. An excerpt:

```
id: "UUID primary key",
email: "unique, validated email address",
password_hash: "bcrypt hashed password",
first_name: "required string, 2-50 characters",
role: "enum: 'user' | 'admin', default 'user'",
status: "enum: 'active' | 'inactive' | 'suspended', default 'active'",
created_at: "timestamp, auto-generated",
updated_at: "timestamp, auto-updated"
```

An enum is a field limited to a fixed set of values, and both enum fields here carry a default. The full entity also includes `last_name`, `email_verified` (boolean, default false) and `last_login` (a nullable timestamp).